Over lunch, a product manager at a design-tool startup hears that the Model Context Protocol (MCP) is getting a standard way to check and rewrite agent traffic. She wants to put support for it on the roadmap and asks a developer whether it is already part of the protocol.

The developer should look at SEP-1763, titled "Interceptors", the proposal that motivates the MCP Interceptors Working Group. It is found at https://github.com/modelcontextprotocol/modelcontextprotocol/issues/1763. The group's charter dated 2026-04-21 listed SEP-1763 in Draft status, with no target date and the champion marked TBD. Interceptors, the planned validators and mutators for context operations, were therefore not an accepted MCP primitive at that time. An accepted SEP defining the primitive was one of the group's success criteria. The honest roadmap label for that date was proposed rather than available.